`claude.ai/admin-settings/claude-tag` is the page in the Claude console where an admin starts moving a Slack workspace from the earlier Claude in Slack to Claude Tag. If the workspace isn't paired with the Claude organization, the admin runs setup. A workspace that is already paired is already on Claude Tag. After pairing, channels and DMs from users with a linked account answer with the New version (Claude Tag) by default, so no per-channel action is needed.